`JsonSchemaLocalValidation` belongs to the package `com.anthropic.core` in the Anthropic Java SDK. Its value `NO` is given per tool, as the second argument of `addTool()`, and leaves the check of that tool's JSON schema to the Claude API. The builder involved is the beta one, from `com.anthropic.models.beta.messages.MessageCreateParams`. `GetWeather` below is a tool class that the application defines.

```java
import com.anthropic.core.JsonSchemaLocalValidation;
import com.anthropic.models.beta.messages.MessageCreateParams;
import com.anthropic.models.messages.Model;

MessageCreateParams.Builder createParamsBuilder = MessageCreateParams.builder()
    .model(Model.CLAUDE_OPUS_5_6)
    .maxTokens(2048)
    .addTool(GetWeather.class, JsonSchemaLocalValidation.NO)
    .addUserMessage("What's the temperature in New York?");
```